**An integration test sent a request one second after revoking**

Your test ends a connection, immediately sends a customer-billed request, and sees it succeed. That outcome is consistent with Linked billing (Claude Platform OAuth, beta), where fresh requests are typically cut off within about 10 seconds, regardless of which side ended the link. A request that had already started goes further still: it runs to completion, and its cost falls on the customer. Write such tests on the assumption that an unlink is not instantaneous.